TikTok Ads Skills by PaidSync.ai, a plugin in the Claude marketplace, contains six skills. Their names are tiktok-account-audit, tiktok-campaign-build, tiktok-creative-fatigue, tiktok-pixel-events-check, tiktok-results-recap and tiktok-wasted-spend. Every name begins with the prefix "tiktok-" and continues with the job the skill does on TikTok Ads, such as auditing an account, planning a campaign or finding spend that is not paying back.